**Our security vendor only wants to look at sensitivity labels on uploads. With Inference hooks, do we have to send them the whole document to make that work?**

No. Inference hooks, available to Claude Enterprise organizations, include file checks in beta, and your AI security server can return allow or deny for an uploaded file using only its Microsoft Purview sensitivity labels (MIP labels). Turn on **Check files** and leave **Send file content** at its default of off. The file frame, which is the request Anthropic sends for a checked file, then carries none of the file's bytes or text.

That applies to file frames and nothing else. Prompt frames are separate, and one of them can still contain text taken from a file your server allowed.